Priya runs reporting for a furniture retailer and asks Claude Code for sales breakdowns every week. She wants a helper that queries the database but doesn't damage it, and she wonders whether a keyword check is enough protection.

The database query validator example for Claude Code subagents fits her goal. A subagent is a specialized assistant that works in its own context window with its own system prompt and tool access. This one, named `db-reader`, has Bash access and a hook, a command that Claude Code runs before each Bash call. The hook blocks commands containing common SQL write keywords such as `INSERT`, `DELETE` and `DROP`.

The keyword check alone is not enough. The hook lets other kinds of writes through, so Priya should have `db-reader` connect with a read-only database user.